# Keeping the display and the content blocks separate

A streaming client for Resumable Messages, a beta feature of Claude Platform, maintains two things: the text on the user's screen and the content blocks that it assembles from deltas. They follow different rules, and merging them makes output appear twice.

A delta marked `replayed: true` shows the difference. The block needs that delta, because blocks are built from every delta. The screen should skip it when the output was shown earlier. In this Python sketch, `block` and `screen` are the application's own objects:

```python
def on_delta(delta, block, screen):
    block.add(delta)
    if delta.get("replayed") and screen.already_shown(delta):
        return
    screen.show(delta)
```

The screen also has to be able to take output back, in two situations.

The first is a failed resuming request, meaning a request that carries a resumption token. After a 429, a 5xx (a 529 with `resumption_token_check_unavailable` included), a stream `error` event, or a response that never comes, the client resends with the same token. A served retry writes new output, so the new output of the failed stream must be removed. Each served retry is billed and can run server tools again.

The second is starting the turn again when no usable token remains. The request goes out with no token and without the turn's blocks, and everything that the turn displayed is removed.

One failure sits outside these rules. A token comes only at the end of a response, so a first request whose connection drops can't be resumed, and the error recovery steps for streaming messages apply.